`scripts/smoke_chat.py` in Anthropic's anthropics/commerce-agents repository replays the prompts listed in the telecom example's README. With `--vertical telecom` it runs three storefront turns: a plan comparison, an upgrade eligibility question and a plan switch. Adding `--merchant` runs five portal turns. The third portal turn, "That's fine — apply it.", applies nothing until the change is approved on its card, and the last two turns follow that approval.

```bash
scripts/smoke_chat.py --vertical telecom
scripts/smoke_chat.py --vertical telecom --merchant
```